Plan for a lag around launch day: people who add your connector may not see Claude's **Continue with Claude** dialog box (beta) until about 2 hours after Anthropic enables it. Disabling has a similar lag of about 2 hours and starts with a request to Anthropic support. The moment the dialog box shows up, add the connector from its listing and test the flow there. In the Claude Console, the sign that the wait has started is the status **Live** in the connector's **Sign-up with Claude** column.